"AI agents with a human touch" is a heading on Anthropic's AI agents solutions page. The line beneath it states that "Claude's conversational style leads to true collaboration between AI agents and users." The point Anthropic makes under this heading concerns the way Claude converses with people, and it is the company's own claim, attached to no specific Claude version.